**An `overridden` event with no Sandbox row in `/status`**

The OpenTelemetry collector logs a sandbox event with `reason` `overridden`, yet the Claude Desktop SSH session has neither a sandbox message nor a **Sandbox** row in `/status`. That combination occurs in Claude Desktop 20.24353.0 or later when the host's own Claude Code managed settings switch the sandbox off. Such settings also displace the organization's entire policy, which can bring up the policy message, unless they contain this entry:

```json
"parentSettingsBehavior": "merge"
```